"I put those away in January, so why is the whole conversation still there?" The question comes from a developer at a crossword syndicate, whose agent tests clues for ambiguity. She had archived each finished run and counted it as gone.

Archiving and deleting do different things in Claude Managed Agents (beta). An archived session keeps its history. That history remains until the session is deleted.

Archiving suits the puzzles whose clue discussions an editor might want to reread. For sessions she no longer needs, deletion is the right action. Before deleting, she can copy any events worth keeping to her own logs with the events API and download the files the session produced, since those are deleted with it. A `running` session cannot be deleted.